**Passing a `slch_` or `slws_` ID where Slack's ID is expected**

Putting a `slch_` channel ID or `slws_` workspace ID, both issued by the beta Claude Tag API for Claude Enterprise organizations, into a slot meant for Slack's own ID fails because the value begins with the wrong letter. Those slots are query parameters such as `slack_channel_id` and the fields under `slack` in a request body. A value also fails if it exceeds 32 characters, or if a character after the first is neither a capital letter nor a digit. Each failure returns `400`.